**Q: `purview_sensitivity_labels` is null on a bunch of uploads in my chat export. That means they're unlabeled, right?**

It doesn't. In the Get chat messages response of Anthropic's Compliance API (`GET /v1/compliance/apps/chats/{claude_chat_id}/messages`), `purview_sensitivity_labels` gives the Microsoft Purview sensitivity labels that an uploaded file had at upload, and null means that no answer is available. One cause is timing: Anthropic had not enabled this field for your organization when the file was uploaded. The field is also always null for a project file.

A null value therefore leaves open whether the file carried a label. The only result that means the file had no label is type `found` with an empty `labels` list.